**Q: Our brand uses a typeface that we normally pull from a public font CDN, and I'd love to have it in the headings of the MCP App we're building for Claude. Do I just add the CDN's domain somewhere?**

Bundling the font into your widget is the preferred route. The allowlist you would otherwise edit is `resourceDomains`, inside the `_meta.ui.csp` object on your UI resource, which configures the content security policy. That setting reaches beyond fonts: each origin in it is added to `script-src` and `style-src` as well, so a public CDN listed there could serve executable code to your app. A bundled font needs no such entry.

If you also want Claude's own font, Anthropic Sans, through `applyHostFonts`, the list does need `https://assets.claude.ai`:

```ts
csp: { resourceDomains: ["https://assets.claude.ai"] }
```